Automatic resumption in the Anthropic TypeScript SDK is bounded: once a limit is hit, the caller receives the turn in whatever state it has reached. A tool runner halts at such a turn, and a message thread, the beta feature that keeps the conversation on the server, stays within those same bounds when resuming. You set the bounds through the options of `betaAutoResumeMiddleware`, which takes `maxResumes`, `shouldResume` or the two together.